Priya runs engineering for a small company that sells a tutoring app built on the Claude API. Her students work through one topic, finish it, and move on to the next. She would like the chat history condensed at those natural breaks, but she had assumed that summarizing happens only once a conversation grows long enough to hit a limit.

On September 14, 2026, Anthropic announced on-demand compaction, in beta on the Claude API. Compaction means replacing earlier messages with a summary of them. The on-demand version lets the application decide when a conversation gets summarized, instead of waiting until it hits a limit. Priya's app can choose the end of each topic as its moment: it sends the top-level `compaction` parameter, and the API returns a signed compaction block that summarizes the messages it sent.